Booking a tennis court through the city's website is tedious, so a developer builds an assistant in which Claude navigates the site. The conversation opens with several text-only turns about dates and partners. On the turn where the first picture of the page arrives, the cached history isn't reused.

This is expected with the browser use tool on the Claude API. As with computer use, whether screenshots are present affects the messages cache. In prompt caching, a change invalidates its own level of the `tools` → `system` → `messages` prefix and everything after it, and going from no images to images, or back, is a messages-level change.

The assistant's tool definitions and system prompt are not invalidated by that switch. The developer can avoid repeated misses by not flipping between requests with and without screenshots, and should place the toolset's `cache_control` on the browser use toolset entry.